Auditing backlinks, improving internal links, planning content, drafting article briefs and writing answers are five tasks attributed to a single plugin on the claude.com marketplace. The answers are described as "concise, source-backed answers." The plugin credited with these tasks is SEO & GEO & AEO Optimizer - Automations.app, and the description is the one given in its marketplace listing, which also counts 19 skills in the plugin.